A podcast hosting service runs a Claude Platform MCP tunnel (research preview) on version 1.x of the Anthropic Helm chart. Preparing to move to 2.1.0, the developer notices that his `values.yaml` keeps the tunnel's identifier under `api.wif.tunnelId` and wonders whether that key still applies.

Chart 2.0.0 moved the tunnel ID to `tunnel.id`. Before upgrading, he moves the `tnl_...` value there and removes `api.wif.tunnelId`:

```yaml
tunnel:
  id: tnl_...
```

Leaving `tunnel.id` unset would also be safe. The setup component, which provisions the tunnel credentials under programmatic access, reuses the tunnel ID already stored in the `mcp-tunnel` Secret when it re-runs, and it never creates a second tunnel. The reason to make the explicit move anyway is that `values.yaml` then stays accurate about which tunnel the release uses.